**Q: Who decides where outputs get written in ip-legal, and who decides on cross-matter access?**

The matter-workspace skill decides neither. In the ip-legal plugin of Anthropic's claude-for-legal repository, it is a thin file-management layer and does not auto-route outputs. It tells a substantive skill, meaning one that does the actual legal work, which matter folder is active; the substantive skill decides where to write and what to put there.

On cross-matter access, the matter-workspace skill makes no judgment about whether reading across matter folders is appropriate. It reads the `Cross-matter context:` flag in the practice-level CLAUDE.md, the plugin's practice profile, and obeys it.